# Test Plan for a Python Inference Hooks Signature Verifier

The function under test runs in an AI security server, the service that Anthropic calls for Inference hooks verdicts (Claude Enterprise only). It needs only Python's standard library.

```python
import base64
import hashlib
import hmac
import time

TOLERANCE_SECONDS = 300


def verify(secret: str, headers: dict[str, str], body: bytes) -> bool:
    lowercased = {name.lower(): value for name, value in headers.items()}
    try:
        message_id = lowercased["webhook-id"]
        timestamp = lowercased["webhook-timestamp"]
        signatures = lowercased["webhook-signature"]
        signed_at = int(timestamp)
        key = base64.b64decode(secret.removeprefix("whsec_"), validate=True)
    except (KeyError, ValueError):
        return False
    if not key or abs(time.time() - signed_at) > TOLERANCE_SECONDS:
        return False

    payload = f"{message_id}.{timestamp}.".encode() + body
    expected = b"v1," + base64.b64encode(
        hmac.new(key, payload, hashlib.sha256).digest()
    )
    return any(
        hmac.compare_digest(expected, candidate.encode())
        for candidate in signatures.split()
    )
```

| Case | Expected |
| --- | --- |
| Correct signature, secret containing `+` and `/` | `True` |
| Timestamp 6 minutes old, or 6 minutes ahead | `False` |
| Timestamp `"soon"` | `False` |
| Secret that is not valid base64 | `False`, no crash |
| Secret that is only `whsec_` | `False` |
| Non-ASCII text in the signature header | `False`, no exception |
| No signature headers | `False` |

The first case catches a URL-safe decoder, which derives the wrong key from such secrets. `webhook-timestamp` holds Unix seconds as a decimal string, and the 5-minute tolerance applies in both directions. An empty key must fail because anyone could forge a signature with it. The non-ASCII case passes because the comparison uses bytes, whereas `compare_digest` raises on non-ASCII `str` input.

Missing headers mean an unsigned request. An organization with a signing secret gets only signed requests, the connection test included. An organization that enabled Inference hooks before a secret was required receives unsigned ones until its administrator generates a secret. Its server accepts them only until the administrator confirms that the secret exists.